Restarting a process does not make its spent identity token usable again. Say a service trades a JWT with a `jti` claim for a Claude API access token through Workload Identity Federation, crashes, comes back up, and submits that same JWT. Under the default single-use rule, the exchange fails, just as it does when the Anthropic SDK refreshes from a token file whose contents have not rotated. Both cases carry the reason `jti_reused`.